A bootcamp student named Mei clicked quickly through Claude Code's first launch and now wants different colors. She also wonders what she would get if she had no color choice stored anywhere.

The interface colors come from Claude Code's `theme` setting. The quick way to change it is to run `/config` and edit the **Theme** row. She can also write the key into any settings file, whether user, project, local, or managed:

```json
{
  "theme": "light"
}
```

The default depends on timing. Until first-run setup is finished, it is `"auto"`, which matches the terminal's light or dark background. Finishing setup saves the theme that was picked, so Mei's hurried choice was stored. After setup, Claude Code falls back to `"dark"` when no value is set.